**Q: I assumed a professional report means lots of white space and some text-only pages. Is that the look Anthropic's initiating-coverage skill goes for?**

A: No, it aims for the opposite. The skill's quality checklist in anthropics/financial-services calls for a dense layout with 60-80% page coverage and minimal white space. Text-only pages do not pass either, because every page of the DOCX initiation report should have both text and visuals, meaning charts or tables. The other professional formatting items are consistent fonts throughout (Calibri, Arial or similar), headers and footers with page numbers, and the use of a professional business report template.